**No answer came back from the Claude API, so the eval case failed. Zero seems like the honest grade?**

A zero reads as a graded, bad answer, and in this case no answer existed to grade. An API failure during an eval case goes into the results as `status: error` rather than `grade: 0`, which keeps failed requests distinct from outputs the grader rejected.

Verify that your eval runner does this instead of assuming it. Before the full paid run, trigger an API error on purpose for a case, then open the result row the runner wrote. If it shows `status: error`, the handling is right. If it shows `grade: 0`, fix the runner first.